**If completeness and brevity conflict in a client-side compaction summary, which should Claude Fable 5.1 favor?**

Completeness wins for the required content, and brevity applies to the rest. Anthropic's instruction for summaries that your own code requests names six things to preserve (problems, options, requests and decisions, current status, open items, hard-to-reconstruct details) and then says:

```text
Be complete on these even at the cost of length; keep everything else concise.
```

It also weights the two speakers differently. What the user said, asked for, shared, or established is kept carefully and close to their own words. Claude Fable 5.1's own explanations and reasoning can shrink much further, down to what they concluded or produced. That shrinking has one limit: nothing in the six required items may be dropped.